Raúl, a data engineer, once pointed Claude Code at Amazon Bedrock for an experiment and left an export of `CLAUDE_CODE_USE_BEDROCK` in his shell profile. Months later, his team lead asks why company policy never shows up in his sessions.

Choosing a third-party model provider bypasses server-managed settings, the configuration that Claude for Teams and Claude for Enterprise organizations deliver from Anthropic's servers. Any of these has that effect:

* `CLAUDE_CODE_USE_BEDROCK`
* `CLAUDE_CODE_USE_MANTLE`
* `CLAUDE_CODE_USE_VERTEX`
* `CLAUDE_CODE_USE_FOUNDRY`
* `CLAUDE_CODE_USE_ANTHROPIC_AWS`
* a non-default `ANTHROPIC_BASE_URL`

`claude doctor` and `/status` report the skipped fetch and its cause. Raúl restores delivery by removing the export from his shell, or by setting the variable to `""` in the `env` block of his user settings. An administrator who wants enforcement without depending on users' shells should deliver the policy as endpoint-managed settings, deployed directly to devices.